**Q: Is there an Anthropic webinar on using Claude in Excel and PowerPoint, and who speaks in it?**

Yes. "How to transform work with Claude for Excel and Claude for PowerPoint" is an Anthropic webinar available on demand. It shows how Claude in Excel and PowerPoint is used and lets viewers hear directly from customers at leading financial firms. Two speakers are featured: Endri Mani, Managing Director & Head of Commercial Innovation at RBC Capital Markets, and Mikkel Krenchel, SVP and Co-Head of Generative AI Business Strategy and Transformation at D.E. Shaw. Anthropic says these customers discuss delivering analyst-grade outputs with greater speed, precision and quality.